# Planning note: a periodic plugin review for a Claude Enterprise organization

**Purpose.** Once a quarter, an Owner reviews which plugins and skills people in our Claude Enterprise organization use, whether our plugin sources still suit us, and whether a popular plugin should reach more people. The same views exist on the Team plan.

**Question 1: What do people use?**
We start from the one view that spans all of our plugins and skills: the **Inventory** tab of **Plugins & skills** in **Organization settings**, or the **Plugins** page in the layout with a **Library** group. There are two ways to find the items in use. The reviewer can read the **Users (30d)** column, or choose **Most users** under **Sort**, which brings the most-used items to the top. We sort first and then read the column. The figure covers the last 30 days, so it doesn't describe the whole quarter.

**Question 2: Do we keep the directory as a source?**
The directory is where plugins are listed publicly. Anthropic runs automated validation and a security scan on every version of a plugin listed there. The reviewer records that process as an input to the decision.

**Question 3: Should a top plugin reach developers too?**
A single plugin can be rolled out to members in claude.ai and Cowork and also to developers in the Claude Code command line. For each item near the top of the **Most users** order, the reviewer asks the engineering leads whether developers want it at the command line, and plans an organization-wide rollout when they do.